**Briefing: sending Claude Office add-in traces to your own collector**

The Claude Office add-in produces OpenTelemetry traces, and three manifest keys direct them to a collector that the customer operates. The manifest is generated with the `claude-for-msft-365-install` plugin.

**Destination.** `otlp_endpoint` holds the collector's base HTTPS URL. The add-in adds `/v1/traces` to it and posts the traces over OTLP/HTTP. Because the add-in runs inside a browser WebView, gRPC is not supported. When the key is left unset, no custom collector is configured.

**Authentication.** `otlp_headers` carries the headers that the collector needs for authentication. It follows the `key1=value1,key2=value2` format of the standard `OTEL_EXPORTER_OTLP_HEADERS` variable, and the value has to be URL-encoded in the manifest.

**Labelling.** `otlp_resource_attributes` adds attributes to the OpenTelemetry Resource on every span, which helps when a collector requires particular attributes for routing or attribution. Its format matches the standard `OTEL_RESOURCE_ATTRIBUTES` variable, for example `team.name=platform,deployment.environment=prod`. Three attributes are already set by the add-in: `service.name`, `service.version` and `git.sha`. Supplied values are merged on top of them.

**Reach.** Keys set in the manifest give the whole organization one collector. Per-user routing belongs in the bootstrap endpoint, the customer-hosted service that returns per-user configuration, because Anthropic's Entra app does not carry the `otlp_*` keys as extension attributes.